**Is there something I can add to Claude so it stops sounding like a chatbot and writes more like me?**

Idiolect, a plugin listed in the Claude marketplace, is built for that purpose. Its tagline is "Make Claude write in your real writing voice," and its listing says it has Claude write in your voice instead of a generic AI one. The plugin learns your voice from a few things you have actually written and builds a portable profile of how you write. The drafts and rewrites that it returns afterward are meant to sound like you. The marketplace page for Idiolect has an "Add to Claude" link, which opens in a new tab.